**Q: How do I get a Slack channel off the old Claude in Slack version?**

Open the Claude Tag admin settings and find the channel's page under **Claude's access > Channels** (`https://claude.ai/admin-settings/claude-tag?access=channels`). Go to that page's **Advanced** tab and set **Claude Tag version** to **New**. That moves the channel off Legacy, the earlier Claude in Slack version, under which Claude no longer answers `@Claude` mentions.

Switching to **New** doesn't guarantee a reply everywhere. In a channel that includes a Slack guest, and in a Slack Connect channel shared with another company, the guest setting then decides whether Claude answers. Check that setting if one of those channels still gets no answer after the switch.